**We get a pile of NDAs every week. Is there something in Anthropic's knowledge work plugins for in-house counsel, and what does it connect to?**

There is: the legal plugin in the anthropics/knowledge-work-plugins repository. Triaging NDAs is one of its tasks, along with reviewing contracts, navigating compliance, assessing risk, prepping for meetings and drafting templated responses. It lists five connectors, the links that wire Claude to external tools via MCP servers: Slack, Box, Egnyte, Jira and Microsoft 365. Like the rest of the collection, the legal plugin is built for Claude Cowork and is also compatible with Claude Code.